A team lead remembers a vault from a finished project, but it is missing from the list that her Terraform configuration prints. The vault had been archived when the project ended, and she wants it to show up again in the listing.

Her list comes from the `anthropic_beta_vaults` data source in the Anthropic Terraform provider (public beta). By default it leaves archived vaults out, because its Boolean argument `include_archived` defaults to `false`. Setting the argument to `true` brings archived vaults into the results:

```hcl
data "anthropic_beta_vaults" "with_archived" {
  include_archived = true
}
```

In the returned `items` list, she can tell the two kinds apart by `archived_at`, which gives when a vault was archived and is null for a vault that is not archived.